Sailing-club members get a morning briefing from an agent built on Claude, which was just given a tide-table tool. The briefing's eval score is flat, and the developer cannot tell whether the tool is useless or simply unused.

Eval hill-climbing, which improves a Claude app in rounds against a fixed eval, splits this into two questions: "did the mechanism engage" and "did it help." Each gets its own column. Engagement is tracked with a leading indicator of the mechanism firing, such as how often the agent wrote to memory, called the tool, or produced the artifact. The score answers whether it helped.

For the sailing briefing, the developer adds a column showing how often the agent called the tide-table tool, kept distinct from the score column. Reading the two side by side shows whether the tool went untouched or was called without improving the briefings.